Kenji, a freelance web developer, wants to use Claude Code cloud sessions on a client's code. He cannot remember whether he ever finished linking GitHub, and he is unsure whether the link he may have made months ago still works. He would like one screen that answers both questions.

That screen is Settings › Connectors › GitHub. Claude Code 2.1.282 (September 24, 2026) added Claude GitHub App status there for cloud sessions. The status showed whether the Claude GitHub App is installed and whether it is reachable for the account. It came with steps to connect, install or reconnect. Kenji opens Settings › Connectors › GitHub, reads whether the app is installed and reachable for his account, and follows whichever of the three sets of steps applies.